**Polling for self-hosted work with a gcloud token**

The token printed by `gcloud auth application-default print-access-token` can authorize a request for work items queued in a self-hosted Claude environment. The URL names the Google Cloud project, the `global` location and the workspace, then continues after `/invoke` with the environment's work route.

```bash
curl https://claude.googleapis.com/v1/projects/$ANTHROPIC_GOOGLE_CLOUD_PROJECT/locations/global/workspaces/$ANTHROPIC_GOOGLE_CLOUD_WORKSPACE_ID/invoke/v1/environments/$ENVIRONMENT_ID/work/poll \
    -H 'anthropic-version: 2026-10-21' \
    -H 'anthropic-beta: managed-agents-2026-04-01' \
    -H "Authorization: Bearer $(gcloud auth application-default print-access-token)"
```

This is the beta Poll for Work endpoint on Google Cloud (Anthropic managed), which the pre-built environment worker from the SDKs and CLI calls without manual invocation.